Unified Claude, which combines chat and Cowork into one experience in Claude Enterprise, keeps users' existing work. When an organization moves to it, chats, projects and session history carry over. That includes old Cowork sessions, with one condition: sessions that a user ran locally stay on the computer where they ran.